**Upgrading from a `0.x` release of the `anthropic` package**

A Python application that calls the Claude API through a `0.x` version of the `anthropic` package has a dedicated guide to consult when it moves up to v1. Developers in that position should open the anthropics/anthropic-sdk-python repository and read the v1 migration guide for the Anthropic SDK for Python, which is stored there as `MIGRATION.md`.